Chen works in a very large repository that he cloned only partially, and he has a Bash sandbox configured. He asks Claude Code to set up a second working copy for a side task and wonders how the repository data missing from his disk will be obtained.

Claude Code 2.1.309 changed worktree creation and reuse so that git no longer fetches objects on demand. The change covers two cases: ordinary clones, and partial clones with a Bash sandbox configured. For the second case the changelog adds that such a partial clone fetches the objects first.

Chen's setup is the second case. When a worktree is created or reused in his repository, the objects are fetched first and not on demand. A colleague with an ordinary clone also gets no on-demand fetching during worktree creation or reuse.